**Q: If a third-party MCP server can render HTML and JavaScript inside my chat client, what stops it from reading my cookies or messing with the page?**

The sandbox does. MCP Apps, the interactive HTML interfaces that Model Context Protocol servers return, run in a sandboxed iframe that isolates them from the host application. From inside it, an app cannot:

- access the parent window's DOM (the page's document structure)
- read the host's cookies or local storage
- navigate the parent page
- execute scripts in the parent context

The sandbox is designed to keep apps from escaping to reach the host or user data. Anything the app exchanges with the host travels through the postMessage API.